For a home-automation dashboard, a hobbyist writes a shell script that calls the Claude API directly over HTTP, without an SDK. She has an OAuth token instead of an API key, pastes it where her old key used to go, and receives a 401 on every call.

The token is in the wrong header. An OAuth bearer token sent through `x-api-key` makes the Claude API return 401 `authentication_error`, so this form fails:

```
x-api-key: <token>
```

For raw HTTP requests with an OAuth token, the credential goes in the `Authorization` header with the `Bearer` prefix:

```
Authorization: Bearer <token>
```

She should delete the `x-api-key` line and add the `Authorization` line in its place. A retry loop around the original request would accomplish nothing, because 401 is not a retryable status.